An operations engineer at a bike-rental startup handles every scan error on her fleet-maintenance plugin in one way: upload again at once. Two of the errors sound alike to her, but they call for different responses.

Both appear as `reason` on a `content_scan` whose `status` is `errored` in the Plugins API on Claude Platform.

| `reason` | Meaning | Response |
| --- | --- | --- |
| `scan_did_not_finish` | The scan did not finish, or its result is no longer available. | Get a new scan. |
| `scan_unavailable` | The scan could not run, or its result is unavailable at the moment. | Check the unavailable result before anything else. |

For the first, an organization-owned plugin in a `manual` marketplace gets a new scan when the same files are uploaded as a new version. For the second, she begins by reading the version again after a few minutes and acts on the result if it has changed.